**Our Linked billing app just went Active. Do the $50 limits our testers set disappear now, and what will new customers see?**

Those caps don't go away by themselves. In Linked billing (Claude Platform OAuth, beta), a monthly spend cap saved during testing remains after the app goes live, and the customer can then raise it or remove it.

For anyone linking to the live app, setting a cap on the approval page is optional. The amount field begins blank, and **Continue without a limit** is available. Customers can also remove a cap in the Claude Console, and the amount they choose has no practical maximum.